`url`, `mount_path`, `authorization_token` and `checkout` are the fields that accompany `type: "github_repository"` in the `resources` array of a Claude Managed Agents (beta) session. They give the repository's address, the path where it is mounted, the token that authorizes access and what to check out. This TypeScript entry, passed to `client.beta.sessions.create`, mounts the `main` branch and takes its token from the `GITHUB_TOKEN` environment variable:

```typescript
resources: [
  {
    type: "github_repository",
    url: "https://github.com/owner/repo",
    mount_path: "/workspace/repo",
    authorization_token: process.env.GITHUB_TOKEN,
    checkout: { type: "branch", name: "main" },
  },
],
```